Halfway through a chat with Claude about a charity auction, volunteer coordinator Tunde realizes that he wants the plan to end up as a real Google spreadsheet and a slide deck. He asks whether Claude can make those files without him leaving the conversation.

Anthropic released a way to do that on October 6, 2026: new Google Docs, Sheets, and Slides connectors, in beta, which Claude uses to create and edit Google files directly from Claude. They arrived alongside Claude for Google Workspace, an add-on that works in the opposite direction by putting Claude inside an open Google file. Tunde is starting in the chat, so the connectors are the ones he needs. He turns them on, then asks for the sheet and the deck.